`anthropic.environment.work` is the OpenTelemetry span that groups tool spans in a Claude Managed Agents self-hosted sandbox, where tools execute on infrastructure you control. There is one such span per work item, the unit of work that a worker claims from Anthropic's queue. The SDK environment worker for Python, TypeScript and Go emits the tool spans beneath it from its own process. The Claude API itself emits no tool spans for tools that your sandbox runs.